**Seven skills and a PostToolUse hook**

Seven skills plus a hook that runs after a tool call make up one memory plugin for Cowork. The hook is named `PostToolUse`. Among the skills, `cowork-mem` handles persistent memory, `do` executes tasks, `knowledge-agent` answers questions, `make-plan` creates work plans, `mem-search` searches memory, `smart-explore` explores a project or codebase, and `timeline-report` generates a chronological report. These components belong to Cowork Memory, a plugin listed in the Claude marketplace.